**A dormant key that holds up the Claude Desktop migration**

A migration from a cloud provider to Claude Enterprise can sit waiting because of a key that Claude Desktop ignored on the cloud provider. Claude Enterprise honors it and confines tasks to the VM sandbox. Organizations that require VM-sandbox-only tasks there should talk to their Anthropic account team before they migrate. For everyone else, the key comes out of the policy or profile during the configuration change and stays out, since restoring it blocks users from continuing migrated tasks. Look for `requireCoworkFullVmSandbox` with the value `true`.